**New to this. My healthcare app uses Claude with strict tools and handles patient records. Where in the request is that data actually allowed to go?**

Put it only in message content. Protected health information (PHI) should appear in the prompts you send and the responses Claude returns, because that is where HIPAA safeguards protect it.

Keep it out of the schemas in your tool definitions. Strict tool use (`strict: true` on a tool) compiles each `input_schema` and caches the result separately from your messages, and that cache does not get the same PHI protections. So patient details can go in the `messages` you send to the Messages API, while the schema stays generic: no PHI in property names, `enum` values, `const` values, or `pattern` regular expressions.